**Q: I figured Elation Health picked Claude purely on model performance. Was that the whole reason?**

No, performance was one of two reasons. Kyna Fong, CEO and co-founder of Elation Health, explains the choice on Anthropic's healthcare solutions page: "We chose Claude, powered by Anthropic, for the strength of its model and its reputation for responsible AI." Model strength therefore sat alongside a reputation for responsible AI. Fong says it was the combination that mattered in Elation Health's decision: "That balance of performance plus trust was a decisive factor."